**Worked examples: a project plan and a vendor shortlist with Claude Cowork**

Two cases in Anthropic's Claude Cowork product guide turn unstructured documents into structured files.

**Example 1: kickoff notes to plan.** A marketing ops lead has messy notes and a half-defined scope after a website-redesign kickoff. The guide's prompt:

```
Read ~/Projects/website-redesign/kickoff-notes.md. Turn it into a project plan with milestones, task breakdown under each milestone, owners (use the names mentioned in the notes), a rough timeline assuming a six-week delivery, and a risks section. Output as both a markdown doc and a CSV.
```

Two files come back, a plan for people to read and a structured CSV for a tracker. The guide says ambiguous spots in the notes get flagged instead of filled with invented details. Its tip is to request the ambiguity list outright ("flag anything you had to guess"), since resolving five clarifying questions up front is faster than finding invented details later.

**Example 2: proposals to shortlist.** A finance analyst must compare five proposals for her director:

```
In ~/Vendors/proposals there are five PDFs from different analytics vendors. Extract from each: price, implementation timeline, what's included, what's extra, SLAs, and references. Produce a comparison table as an .xlsx file and a short written recommendation explaining which two I should shortlist and why.
```

The spreadsheet gives each option a row and each criterion a column, and a written rationale accompanies it. When a proposal does not address a criterion, the guide says Claude Cowork notes the gap rather than guessing. This prompt lists its criteria, as the guide advises. If they are omitted, Claude Cowork picks reasonable ones that may differ from what the user would have chosen.